**Do I swap the install name only in the namespace flag?**

*Our Claude Enterprise MCP tunnel was applied with plain `kubectl apply` under the install name `edge-tunnel`. How much of each troubleshooting command do I translate?*

Helm commands assume `values.yaml` and the name `mcp-tunnel` unless a step says otherwise. With another install name, yours replaces `mcp-tunnel` in each step and command for that install, not just after `-n`, and that includes steps on linked pages.

Your deployment tool doesn't exclude you from the Helm fixes. Installs done with `kubectl apply` (Kustomize included) or Argo CD follow the Helm instructions wherever that tool has no instructions of its own.